**Skill discovery follows the checked-out ref**

The checked-out ref of a `github_repository` resource determines which skills an agent receives in Claude Managed Agents (beta `managed-agents-2026-04-01`). That resource clones a repository into the session's container, and its `checkout` field pins a branch or commit. Skills are discovered from `.claude/skills/` as it exists on that ref, so a branch with different skills yields different skills. Discovery is limited to Anthropic-hosted `anthropic_cloud` environments. With this Python setting, the agent gets the skills on `main`:

```python
"checkout": {"type": "branch", "name": "main"}
```